Suppose a Claude Managed Agents (beta) session was archived before a tool result reached it. Resending can't change the server's refusal, so the TypeScript reference custom tool loop logs it and discards the event. That applies to every status under 500 except five: 401 and 403 are thrown to the caller, while 408, 409 and 429 join 5xx responses and status-less API errors in being tried again after a 10-second wait. Errors that aren't `Anthropic.APIError` instances, and any failure after the abort signal fires, are thrown too. This policy surrounds the loop's `sessions.events.send` call.